Claude Sonnet 4.6 bills prompt caching by operation. Writing to the 5-minute cache costs $3.75 per million tokens, and writing to the 1-hour cache costs $6 per million tokens. A cache read costs $0.30 per million tokens, equal to 10% of the model's $3 base input price. The 10% ratio applies to Claude Sonnet 4.6 but is not universal, because cache read pricing varies from model to model.